# Comparison: `ai-governance-legal` and `legal-builder-hub`

These two plugins from Anthropic's Claude for Legal repository both assess things and keep them current, but their objects differ. The first works on AI systems, vendor terms and AI policy. The second works on community legal skills that a lawyer might install. Commands take the form `/<plugin>:<name>`, as in `/ai-governance-legal:ai-inventory`.

| Purpose | `ai-governance-legal` | `legal-builder-hub` |
|---|---|---|
| Setup | `cold-start-interview` learns the AI governance practice. | `cold-start-interview` does a practice profile interview and a starter-pack recommendation. |
| Surveying | `ai-inventory` records role and risk tier per system for the EU AI Act. | `registry-browser` searches watched registries, and `related-skills-surfacer` suggests skills from activity in other plugins. |
| Assessing | `use-case-triage` answers approved, conditional, or no; `aia-generation` runs an AI impact assessment in house format; `vendor-ai-review` tests vendor AI terms against governance positions. | `skills-qa` evaluates a skill against the Design Framework. |
| Adding something new | `policy-starter` drafts a firm AI usage policy from published model policies, adapted to the practice profile. | `skill-installer` installs a community skill with trust checks. |
| Following change | `reg-gap-analysis` diffs a new AI regulation against the governance posture, and `policy-monitor` keeps the AI policy current with practice. | `auto-updater` checks for updates to installed community skills. |
| Housekeeping | `matter-workspace` manages practice-level matter workspaces. | `disable` turns a skill off without removing files, and `uninstall` removes one installed via the hub. |

In `legal-builder-hub`, `disable` and `uninstall` are two commands for one underlying skill, skill-manager. The hub also has a scheduled agent, registry-sync, that makes a periodic check of watched registries for updates.